Roles that write to a customer-held Enterprise Frontier Safeguards (EFS) S3 bucket get more KMS access than the role that only reads. In Anthropic's CloudFormation template, ingest and maintenance are each allowed `kms:GenerateDataKey` and `kms:Decrypt`, whereas the read role is limited to `kms:Decrypt`. All three grants carry a condition that `kms:ViaService` equal `s3.${AWS::Region}.${AWS::URLSuffix}`, so they work only when the request arrives through S3. They also point at a single resource, the bucket's own encryption key, declared in the template as `RetentionKey`.